**Delete a Message Batch with curl on the Claude API**

Delete a Message Batch can be called on the Claude API at `api.anthropic.com` with a single curl command:

```bash
curl https://api.anthropic.com/v1/messages/batches/$MESSAGE_BATCH_ID \
    -X DELETE \
    -H 'anthropic-version: 2026-10-21' \
    -H "Authorization: Bearer $ANTHROPIC_API_KEY"
```

`$MESSAGE_BATCH_ID` supplies the batch's ID in the URL, `-X DELETE` sets the HTTP method, and `$ANTHROPIC_API_KEY` is sent as a bearer token in the `Authorization` header. The batch must have finished processing; an in-progress batch needs to be canceled first.